**Client deliverable versus internal piece: does the sector-overview skill change anything?**

One instruction applies specifically to client work. When the report is for a client, the sector-overview skill in Anthropic's anthropics/financial-services repository tells Claude to tailor the "so what", meaning the report's takeaways, to that client's specific situation. The skill gives three examples of such situations: merger and acquisition (M&A) target identification, competitive positioning and market entry. The report's purpose is established in the skill's first step, where a client report is one option alongside internal research, pitch material and idea generation. The skill is part of the market-researcher agent plugin.